**Tightening control over design systems on the Enterprise plan**

Publishing, setting the organization default, and deleting are the three design system actions that come under admin control on the Enterprise plan of Claude Design. An Enterprise admin who wants only design leads to publish, for example, can restrict who is allowed to do so. Creating and editing follow a broader rule: having access to Claude Design is enough for a member to create or edit a design system.